**Does Anthropic screen the sites a browser agent visits?**

No filter in the Claude API looks at the URLs Claude opens, and the Python and TypeScript SDKs examine none by default. Screening begins once you give the browser toolset (beta) a function of your own, called a URL policy: `url_policy` in Python, `urlPolicy` in TypeScript. Aim for one that rejects everything outside the task's needs. Even then it sees nothing but `navigate` URLs, which means controlling network traffic takes other measures.